The core workflow of the Zoom Meeting SDK for Windows, as the Zoom plugin's Windows Meeting SDK skill lays it out, runs in four stages. InitSDK comes first. AuthSDK follows and authenticates with a JWT, producing an OnAuthComplete callback. JoinMeeting is third and produces an onInMeeting callback. The last stage is subscribing to raw data. The skill is part of the partner-built Zoom plugin in Anthropic's knowledge-work-plugins repository.